# Decision guide: which tool does Anthropic's pdf skill choose?

Anthropic's pdf skill, stored at `skills/pdf/SKILL.md` in the anthropics/skills repository, includes a Quick Reference table that names a best tool for each PDF task. Start from the job at hand.

**Combining or dividing files in Python?** Use pypdf. A merge adds pages with `writer.add_page(page)`, and a split writes one page per file.

**Combining files from a shell?** Use qpdf:

```bash
qpdf --empty --pages file1.pdf file2.pdf -- merged.pdf
```

**Reading text or tables?** Use pdfplumber, calling `page.extract_text()` for text and `page.extract_tables()` for tables.

**Working with a scanned document?** Use pytesseract for OCR (optical character recognition), and convert the PDF to images first. The skill performs the conversion with `convert_from_path('scanned.pdf')` from pdf2image and then passes each page image to `pytesseract.image_to_string(image)`. Both packages must be installed with `pip install pytesseract pdf2image`.

**Building a new PDF?** Use reportlab, through either its Canvas or its Platypus interface.

**Filling in a form?** The table lists pdf-lib or pypdf, but the procedure lives in a separate file. The skill directs Claude to follow the instructions in FORMS.md.

**Needing something beyond these basics?** Turn to the skill's REFERENCE.md file. It is the stated destination for advanced pypdfium2 usage, for JavaScript libraries such as pdf-lib, and for troubleshooting guides.